The Claude Cookbook's async multi-agent orchestration recipe (June 8, 2026) runs on the public Anthropic Python SDK together with `asyncio`. Any API key works, and a run typically takes under thirty seconds. Setup starts with `pip install -qU anthropic`, followed by a model constant and an asynchronous client:

```python
import anthropic

MODEL = "claude-opus-4-8"
client = anthropic.AsyncAnthropic()
```

`AsyncAnthropic()` reads `ANTHROPIC_API_KEY` from the environment. The value `claude-opus-4-8` is intended to be swapped for the newest Claude model available to the developer.